**Connectors in everyday Claude conversations**

Connectors link Claude to apps and services such as Linear, Slack or Google Drive. After a service is connected, it is switched on for a conversation from the chat menu. The user clicks the "+" button in the lower left of the chat, or types "/", hovers over "Connectors," and toggles on the services wanted for that conversation. Claude then uses them when they are relevant. With Linear connected, the request "Create a new issue for the login bug" leads Claude to create that issue in the user's workspace. A service connected on Claude or Claude Desktop also carries over to mobile: it is available the next time the user logs in on Claude for iOS or Android.

Some connectors are interactive. They can render live interfaces, such as dashboards, task boards and design tools, directly inside the conversation. The Connectors Directory marks them with an Interactive badge.

The same chat menu holds a setting called Tool access, under "Connectors," which controls how connectors load in a conversation. Its default mode, Auto, works well for most users. Someone with 10 or more active connectors should consider On demand, which gives conversations more room.

Connected services are listed in the Connectors section. Selecting one lets the user review its permissions or disconnect it, and the "Disconnect" command is on the connector's page or in its three-dot menu. Disconnecting a service does not delete the user's account with that service.